**Worked example: a Python service that calls the Claude API without spiffe-helper**

A Python service runs beside SPIRE Agent and uses Workload Identity Federation, in which its JWT-SVID (a signed JWT carrying its SPIFFE ID) is exchanged for an Anthropic access token. It fetches the token directly with the py-spiffe library.

```python
import os
import anthropic
from anthropic import WorkloadIdentityCredentials
from spiffe import JwtSource

AUDIENCE = "https://api.anthropic.com"
jwt_source = JwtSource()


def fetch_jwt_svid() -> str:
    svid = jwt_source.fetch_svid(audience={AUDIENCE})
    return svid.token


client = anthropic.Anthropic(
    credentials=WorkloadIdentityCredentials(
        identity_token_provider=fetch_jwt_svid,
        federation_rule_id=os.environ["ANTHROPIC_FEDERATION_RULE_ID"],
        organization_id=os.environ["ANTHROPIC_ORGANIZATION_ID"],
        service_account_id=os.environ["ANTHROPIC_SERVICE_ACCOUNT_ID"],
        workspace_id=os.environ.get("ANTHROPIC_WORKSPACE_ID"),
    ),
)

message = client.messages.create(
    model="claude-opus-5-6",
    max_tokens=1024,
    messages=[{"role": "user", "content": "Hello, Claude"}],
)
print(next(block.text for block in message.content if block.type == "text"))
```

`JwtSource()` connects to the SPIRE Agent socket named by `SPIFFE_ENDPOINT_SOCKET`. The braces in `audience={AUDIENCE}` matter, since `fetch_svid` takes a set of strings. The returned object's `token` attribute is the string that the provider hands back.

`fetch_jwt_svid` is passed as a function. The SDK invokes it before each token exchange, which means every exchange carries an unexpired JWT-SVID.

The value in `AUDIENCE` becomes the token's `aud` claim and has to agree with `match.audience` in the federation rule. The same rule tests the `sub` claim, the SPIFFE ID, with `match.subject_prefix`, using either an exact ID or a prefix ending in `*`.

The exchange returns an Anthropic access token whose lifetime comes from the rule's `token_lifetime_seconds`. That setting has no effect on the JWT-SVID's own lifetime, and the service needs no renewal code because the SDK refreshes the access token automatically.